While reading the history of a tool that drafts long product manuals, a developer finds this request header, added in July 2024 when the tool called Claude Sonnet 3.5:

```
anthropic-beta: max-tokens-3-5-sonnet-2024-07-15
```

She wants to know what it did and whether it stayed necessary. The header turned on longer outputs. From July 15, 2024, sending it to the Claude API allowed Claude Sonnet 3.5 to generate up to 8,192 tokens, which suited lengthy manual chapters. The requirement lasted about five weeks. On August 19, 2024, outputs of 8,192 tokens on Claude Sonnet 3.5 left beta, and the header was no longer required for them. In the manual tool's code, the line is a leftover from that beta period for that one model.